A cost engineer who prices jobs after someone else has read the customer's request wants to know exactly what information will land on her desk.

The customer-inquiry-intake skill in the Claude for Manufacturing plugin produces an intake form that follows `shared/contracts/intake-form.md`, in exactly the shape that the costing skill `quote-build` consumes. At the inquiry level it holds the customer and contact, the RFQ reference, the dates received and due, and the commercial terms as stated: payment, freight, packaging and liability.

Each line then holds the part and description, revision, quantities with their breaks, material, and key specs and tolerances, each with its reading basis, meaning how it was read. The line also carries finish, certifications, its own delivery date, estimated annual usage for a repeat part, and its geometry inputs and geometry path.